Zero Data Retention (ZDR) for Claude Code on Claude for Enterprise is requested by contacting sales or the organization's Anthropic account team; it cannot be enabled from admin settings. The account team submits the request internally. Anthropic then reviews it and, after confirming eligibility, enables ZDR on the organization. All enablement actions are audit-logged.